Garbage collection, just-in-time compilation and hardware optimization give modern runtime environments better performance, and regular updates and patches leave actively maintained technologies with significantly fewer security vulnerabilities. Modern languages and frameworks also fit current development practices and help attract top talent. These are the reasons Anthropic gives, in its Code Modernization Playbook, for retiring outdated languages and frameworks, a change the playbook calls technology stack modernization.